A tempting shortcut for getting tokens for a customer on the deprecated Linked billing scope is to append `offline_access` to `org:billing_attribution`. The shortcut fails with `invalid_scope`, because the deprecated scope has to travel alone in a pushed authorization request. In this Claude Platform OAuth beta, the customer's new approval drops `org:billing_attribution` entirely. With `billing:attribution` and **Offline access** enabled on the app and a default workspace set, the scopes to request are `billing:attribution offline_access`.